**Q: For readability I'd like to hoist the effort system message up near the start of the transcript. Harmless?**

Not harmless. For per-message effort (a Claude API beta, header `mid-conversation-output-config-2026-07-01`), add the `system` message after everything you have already sent, and resend it at the same position on every later request. On models with preserved thinking, three edits cause trouble: inserting the message earlier in the history, relocating it, and deleting it. Each one invalidates the thinking blocks that come after it. What the API then does with those blocks depends on how `prefix_mismatch_behavior` is set. Position also determines which turn the new effort level starts at, so treat the message as a fixed part of the history.